# Decision guide: who fixes a certificate problem in Claude Code?

Certificate trouble in Claude Code has different owners depending on what you see and where the session runs.

**You see `SSL certificate verification failed`.** Messages that begin `Unable to connect to API: SSL certificate verification failed (UNABLE_TO_GET_ISSUER_CERT_LOCALLY)` or end that opening with `(SELF_SIGNED_CERT_IN_CHAIN)` mean Claude Code could not verify the TLS certificate it was given. The rest of the message says what to fix, so read it to the end. At `/login` and during the startup connectivity check, the identical failure reads `SSL certificate error (UNABLE_TO_GET_ISSUER_CERT_LOCALLY). The certificate isn't trusted.`

**The code is `INVALID_PURPOSE`.** Go to your IT team. They should reissue any root or intermediate certificate that lacks the certificate authority (CA) marking or doesn't permit server authentication. Your part comes next: replace the outdated copies in your CA bundle.

**A cloud session shows a certificate that isn't the destination's real one.** Cloud sessions send outbound traffic through a proxy that enforces the network policy, and a mismatched certificate means this proxy ended the connection before the destination did. A host-not-allowed error is not a client-side network problem. Cloud sessions and cloud scheduled tasks run in a sandboxed VM that filters the session network's outbound traffic to the cloud environment's allowlist, a policy that leaves local CLI sessions untouched. The owner of the fix depends on the environment:

| Situation | Who acts |
| :- | :- |
| Your own environment | You edit its network access in the **Edit cloud environment** dialog. |
| Organization-shared environment (read-only in the selector) | An Owner changes it on the **Cloud environments** page in admin settings, https://claude.ai/admin-settings. |
| Unified HIPAA configuration applied | The organization follows that configuration's own network access procedure. |